The Meeting SDK Bot (Linux) guide is part of the Zoom plugin for Claude, found in the partner-built section of the anthropics/knowledge-work-plugins repository. It describes bots that join Zoom meetings as visible participants. When the requirement is Zoom-managed cloud recording instead of raw media capture, the guide narrows the Meeting SDK's role to the joining bot alone. The recording workflow then belongs to the plugin's API and webhook skills, `zoom-rest-api` and `zoom-webhooks`.